An operations engineer is running an experiment in which half of a bulk Claude job should be processed in a geographic region different from the team's usual one. He assumes that he must change the workspace's default, run the job, and change it back.

He can leave the workspace alone. In the Message Batches API (`POST /v1/messages/batches`), the optional `inference_geo` parameter in a request's `params` specifies the geographic region for inference processing. It takes a string or `null`. When a request doesn't specify it, the workspace's `default_inference_geo` is used.

Because each request in the batch carries its own `params`, he sets `inference_geo` on the experimental half and omits it from the rest. The requests without the parameter follow the workspace default, and the others use the region that he named.